Claude Desktop's policy, sandbox and all, can be displaced when new Claude Code managed settings arrive on a device. Administrators run into this while declaring a context window other than 1M tokens for model IDs that sessions on an LLM gateway don't recognize, because the declaration lives in those settings. The procedure titled "Add a key to Claude Code managed settings" is the one to use for adding the key involved, `CLAUDE_CODE_MAX_CONTEXT_TOKENS`.